A QA architect hears that a monitoring agent might carry a bug ticket through requirements, plan, build, test and review with nobody at the keyboard. Her question is what stops a bad early output from flowing into every later phase. Anthropic's AI-native SDLC playbook says Stage 6: Maintenance runs headless, with Claude running autonomously rather than being launched by a person, and it places an independent confidence gate between stages.

The gate takes one of two forms: a deterministic check or an adversarial reviewing agent. In either form its job is the same, which is to decide whether the previous stage's output continues to the next stage or is escalated to a human. The earlier stages of the playbook each require a human to launch the initial steps, while Stage 6 shifts the focus to Claude running autonomously to close the loop.